**Where an issuer's signing keys come from**

Verifying a signature requires signing keys, and the Anthropic Terraform provider reports how those keys are obtained for each federation issuer. The information sits under three nested attributes, all read-only: `discovery`, `explicit_url` and `inline`. Together they make up the `jwks` attribute, which appears on the issuers in the `items` list of the `anthropic_federation_issuers` data source.